Location and network restrictions in Microsoft Conditional Access are not supported for Claude's Microsoft 365 connector with work or school accounts. In Anthropic's testing, the server-side requests always appear to come from Anthropic's IP ranges, wherever the member is. A policy that limits sign-ins to the company network or VPN consequently blocks the connector for every member. The same applies to sign-in frequency policies. Administrators can exclude Anthropic's IP ranges from such policies.